**Lost project access after a group is removed**

Members of a Claude Enterprise organization may find that projects once shared with their team are no longer reachable, even though they are still in the organization and the team's custom roles still exist. This pattern matches a deleted group. Project access granted through the group goes away with it, and only people with another route to those projects keep them. An admin triggers this by opening the menu button at the right of the group's entry and choosing "Delete," an action that isn't possible in Claude for SCIM-synced groups.